**Review notes: components in this Claude Managed Agents plan that already exist**

The plan under review describes a customer feedback triage agent with five components that the team intends to write. Claude Managed Agents provides a feature for each.

**"A timer service that creates a session every Monday."** Scheduled deployments do this. The agent runs on a cron schedule and starts the sessions by itself.

**"A second script that scores the triage and reruns the agent when the score is low."** Look at outcomes. You give the session a target result and a rubric, and a separate grader checks the agent's work against that rubric until the target is met.

**"A monthly cleanup of the agent's notes."** The notes live in a memory store, the collection of text documents that persists across sessions. Dreams is a job built for this purpose. It reads the memory store together with past session transcripts and writes a new, reorganized memory store.

**"A table of user tokens for the feedback service."** Vaults store per-user credentials for third-party services. Each is registered once and referenced by ID when a session is created. The plan also mentions an OAuth-protected MCP server that the agent calls under its own identity. Workload authorization grants fit that case: they are short-lived and signed, and you store no secret.

**"A Go process that picks up sessions for our self-hosted sandboxes."** The Go SDK includes a prebuilt self-hosted worker that claims sessions from a self-hosted environment and runs their tool calls. The `ant` CLI, the Python SDK and the TypeScript SDK include prebuilt workers too.